The ip-clause-review skill in Anthropic's ip-legal plugin has Claude classify each agreement by type during its first step, Orient. The listed types are employment, consulting or SOW (statement of work), vendor MSA (master services agreement), in-license, out-license, collaboration or JDA (joint development agreement), settlement, acquisition or asset purchase, and other. The list answers the step's opening question, "What kind of agreement is this?"